# How to set the import switches before a Claude Desktop migration

When a Claude Desktop fleet moves to the Enterprise Admin Console, two switches under **Claude.ai data import** decide how users get their earlier work back.

## Set automatic import

Automatic import has the app copy a user's earlier work on the device so that it shows under your organization.

1. Find out which inference provider the console gives your users. For Claude Platform on AWS, Claude Models on Google Cloud (Anthropic managed), and Microsoft Foundry, the default is off: users see an empty history, and the app copies nothing until you turn it on. For every other provider, the default is on.
2. Go to **Organization settings > Desktop 3P > Capabilities**.
3. Under **Claude.ai data import**, click the **Automatically import earlier third-party sessions** switch.
4. Click **Save changes**.

Finish these steps before users sign in. A later change behaves as follows:

- **Turned on later:** each device migrates the next time the app starts. If a user re-created a scheduled task in the meantime, it now appears twice. The earlier copy can arrive turned off, or both copies can run, so ask users to check their scheduled tasks.
- **Turned off later:** devices that already migrated keep their items.

## Decide on the import wizard

The second switch, **Enable import**, is in the same **Claude.ai data import** group on the **Capabilities** page and is off by default. Turning it on gives users the import wizard, which they can use to bring in their claude.ai conversations and any local sessions that the migration left out.